A business development rep at a security camera reseller hears that her company has finished linking Salesforce to Claude. When she first tries it, she is asked to sign in to Salesforce, and she suspects that the admin missed a step.

Nothing was missed. With Salesforce in Claude, the plugin built by Salesforce that brings its data and workflows into Claude, the Primary Owner or Owner configures the Salesforce connector for the organization. After that, each member signs in to Salesforce with their own account the first time they use the plugin. She should enter her own Salesforce login, and Claude will then see only what her existing Salesforce permissions allow. The plugin is in beta on all paid Claude plans for organizations Salesforce approves, and it currently works in chat and Claude Cowork (web and desktop).